Clicks on a fitness app's video ads have been sliding for weeks. Rafael, the designer who makes them, suspects the audience has seen the same clips too often, but he needs to know which ones to replace first.

The Supermetrics Ads & Marketing Analytics plugin in the Claude marketplace includes a skill named ad-fatigue for this question. Its listing describes a creative fatigue check across Meta, TikTok, LinkedIn and other connected ad platforms. It looks for two signals together: rising frequency (how often the same people see an ad) and falling CTR (click-through rate). Ads showing that pattern are the ones it identifies as needing a creative refresh.

The listing gives "ad fatigue" as a phrase the skill is used for. It marks the skill "Analysis only," so producing and swapping in new creative is outside what ad-fatigue does.